What happens when someone on Claude Platform tries to create a workspace with one bucket while the organization has named a different one as required? Anthropic refuses the request. The same outcome applies to a request to change a workspace in a way that breaks the organization's rules. Those rules come from **Policy for new workspaces**, the optional organization-wide policy that belongs to Enterprise Frontier Safeguards, which is in beta.